Clients keep rejecting the lab-protocol instructions that Hyun-woo's server provides. His build script computes checksums first and normalizes line endings afterward, and it copies only the name and description from each file's header.

Both shortcuts violate the MCP Skills extension (`io.modelcontextprotocol/skills`), which serves skills, directories whose `SKILL.md` file begins with YAML frontmatter. Servers MUST preserve all frontmatter fields and publish complete manifests computed from the bytes served. A manifest is the list of a skill's files that hosts verify against. Hosts check raw byte size and SHA-256 digest, and compare frontmatter field-by-field with the entry, so altered bytes or dropped fields cause rejection.

Hyun-woo should compute sizes and digests from the final output, list every file, and keep every field. The exception is a skill whose resources are declared `"dynamic"`, meant for generated content without stable digests.